The `max_iterations` setting limits how many iterations an agent gets on an outcome, the rubric-graded target of a session in Claude Managed Agents (beta). It sits on the `user.define_outcome` event and may be omitted, in which case the default of 3 applies. The highest permitted value is 20. This Python event, with `RUBRIC` holding the markdown criteria, sets it to 5:

```python
{
    "type": "user.define_outcome",
    "description": "Build a DCF model for Costco in .xlsx",
    "rubric": {"type": "text", "content": RUBRIC},
    "max_iterations": 5,  # optional; default 3, max 20
}
```